Projects in a personal Claude account move to a Team or Enterprise organization during migration, along with their instructions and files. This covers projects created through Cowork or used with it. Projects on the new version of projects, which is in beta, are excluded, and so are the chats inside them. When Anthropic has switched an existing project to that new version, only the earlier version moves, arriving as an archived project that contains the chats from before the switch.